A product manager has written a launch brief in Claude Docs. The designer should rewrite parts of it, the sales lead should give feedback without touching the wording, and the director only needs to read it. His old habit was sending three separate copies.

One shared doc covers all three people, because Claude Docs has three access levels:

- **Viewers** can read the doc, which suits the director.
- **Commenters** can read and comment, which suits the sales lead.
- **Editors** can read, edit, and comment, which suits the designer.

Editor access does not include renaming or deleting. Only the owner, the person who created the doc, can do either. If the designer thinks the brief needs a better name, she has to ask the product manager to change it.